The example "Company brain" setup in the Claude Tag guide for startups shows how Claude can serve as a team's question-answering resource in Slack. It uses three channels: #ask-anything, #company-wiki and #product-questions. Its connectors, which give Claude access to a team's tools, are GitHub, Notion, Google Drive, Linear, Jira, Confluence, Granola and Metabase. The threads and routines are one question per thread, decision log updates, a weekly stale doc check and a repeat questions recap.